# Support Reply: Four Questions from a C# Team Evaluating Claude Platform

Hello Tomasz,

Here are answers to your questions about the Claude API, in the order you sent them.

**"Does every engineer need an API key on their laptop?"** No. An API key is one way to authenticate among several: Claude Platform also supports signing in with the `ant` CLI, Workload Identity Federation and App Attest. For local development, CLI sign-in is the recommended route:

```bash
ant auth login
```

The command opens a browser. On the first sign-in, the engineer selects an organization (if they belong to more than one) and then a workspace. Afterward, the SDK and the CLI use those credentials automatically, with one exception: they do so only while `ANTHROPIC_API_KEY` is not set. For your CI jobs, or a server with an identity provider, set up Workload Identity Federation instead.

**"Is there a library for our stack?"** Yes. C# is among the languages with a client SDK, which is a client library for calling the Claude API. Your data group's Python scripts and your TypeScript front-end team are covered as well, along with further languages, and the SDKs come with reference documentation.

**"How do we shortlist a model?"** Start with the Models overview. It compares Claude models on two criteria, cost and capability, which gives you both sides of the trade-off you described.

**"Where do we read about context management?"** Context management is a Claude capability, so look in the Features overview. You will find it there with tools, structured outputs and more.

Best regards,
Developer Support